**Q: I tested the renewal command on a fresh Claude Enterprise MCP tunnel (Docker Compose) and it said `server certificate not yet due for renewal; skipping`. Did I break something?**

Nothing is broken, and that log line is the expected result on a new install. The server certificate for the stack's proxy (`mcp-proxy`) lasts 90 days, and the command renews it when 30 days or less remain. The `--renew-before=720h` flag expresses those 30 days in hours. A certificate that was just issued is far from that window, so the command skips.

The command, with your deployment directory's path filled in, is:

```bash
cd /path/to/mcp-tunnel && docker compose run --rm -T setup renew-cert --output=dir:/data --renew-before=720h
```

Now schedule it daily. It doesn't apply if you use your own server certificate, because that deployment has no setup component.